An equity researcher is preparing a note on a listed retailer the night after its earnings call. He needs the reported figures, what management said on the call, and some market context, and he wants to know where each piece came from before he puts his name on the note.

The Kepler plugin for Claude covers those three kinds of material. According to its Claude marketplace listing, it gives citation-backed answers on public company financials, drawn straight from SEC filings, earnings transcripts and market data. "Citation-backed" means that an answer arrives with references to the documents behind it. The plugin works by connecting his Kepler account to Claude, after which he asks his questions in ordinary language. The scope that Kepler's listing states is public companies, which fits the retailer he is writing about.